**Can I give each runner its own base directory named after the host?**

*I'm scripting our Claude Code self-hosted runner fleet and thought `/data/$(hostname)` would keep things tidy. Any downside?*

Don't do that. In Claude Code self-hosted environments (public beta on Team and Enterprise plans), runners are the processes inside your network that run cloud sessions, and every runner in one environment should use the same `--base-dir` and the same `--capacity`. A per-host value such as a hostname or instance ID breaks that rule. It matters because a session requeued from a dead runner gets its checkout path from the new runner's values for those two flags. Pass both explicitly on every runner so that neither depends on a default, for example:

```
--base-dir /workspace --capacity 1
```